Deliverability rate, message volume over time and total contacts are the three analytics views that Claude can open for customer messaging once it is connected to the Sent connector for SMS, WhatsApp and RCS. Sent's tool list has three entries with the dashboard prefix, named `dashboard.contacts`, `dashboard.deliverability` and `dashboard.messages_sent`.